**Jumping between brackets while writing a prompt**

Marek has used vim for fifteen years and types his Claude Code prompts in vim mode. When he pastes a nested JSON snippet and wants to remove one parenthesized or braced chunk, he ends up tapping along character by character to find where it closes.

Claude Code 2.1.301 (October 15, 2026) added the `%` motion to vim mode. It jumps to the matching bracket, and it works alone or together with the d, c and y operators:

```
%    jump to the matching bracket
d%   delete to the matching bracket
c%   change to the matching bracket
y%   yank to the matching bracket
```

With the cursor on the opening brace of the chunk, Marek presses `d%` to remove it. The motion belongs to vim mode, so it applies when that mode is in use on 2.1.301 or later.